The `truncated` status in a Claude API eval belongs on any result row whose response was cut off at `max_tokens`, the cap on output length. Such an attempt did produce output, so the runner (the code that executes cases and records outcomes) writes it to `results.jsonl` as a row, with its `stop_reason` and `status: truncated`. The marker lets the eval count the clipped answer and display it while leaving it out of the wrong answers that feed the average.